Core Maintainer is the role on the Model Context Protocol (MCP) Contributor Ladder that provides project-wide technical leadership. It carries administrative rights on all of the project's repositories. Entry is by invitation, which follows sustained contribution as a Maintainer, the steward of a named area. The authority of the role is defined in the MCP Governance document.